**Worked example: an organization inventory with the Anthropic Python SDK (beta)**

An administrator wants one function that gathers three lists: the values under a project tag key, the RBAC (role-based access control) groups' Claude Code managed settings, and the Claude Tag Slack channels. All three calls are beta methods under `client.beta.organization`.

```python
def inventory(client, project_tag_key_id):
    org = client.beta.organization
    return {
        "tag_values": org.apps.project_tag_keys.values.list(project_tag_key_id),
        "group_settings": org.claude_code.managed_settings.rbac_groups.list(),
        "channels": org.claude_tag.slack_channels.list(),
    }
```

The first call needs the key's ID because values are nested beneath a key. It sends GET /v1/organizations/apps/project_tag_keys/{project_tag_key_id}/values and returns `SyncPageCursor[BetaProjectTagValue]`. If a value is missing, `values.create(project_tag_key_id, **params)` adds it with a POST on that path and returns a `BetaProjectTagValue`.

For the second call, the administrator chose `rbac_groups` among the three sub-resources of `claude_code.managed_settings`. The other two are `configuration` and `rbac_group_default`, and all three share the prefix /v1/organizations/claude_code/managed_settings/. The request is GET /v1/organizations/claude_code/managed_settings/rbac_groups, and the result is `SyncPageCursor[BetaClaudeCodeRBACGroupManagedSettingsSummary]`. Its items are summaries, a separate type from the `BetaClaudeCodeRBACGroupManagedSettings` that `rbac_groups.retrieve(rbac_group_id)` provides.

The third call uses `slack_channels`, which sits beside `slack_workspaces` and `bundles` in the `claude_tag` namespace, under /v1/organizations/claude_tag/. It sends GET /v1/organizations/claude_tag/slack_channels and yields `SyncPageCursor[BetaClaudeTagSlackChannel]`. Should the inventory show an unwanted entry, `slack_channels.delete(id)` sends DELETE /v1/organizations/claude_tag/slack_channels/{id} and responds with `BetaClaudeTagDeletedSlackChannel`.